The `thread` parameter is how a developer turns on message threads in Anthropic's Messages API. It is added to Messages API requests. The first request includes the full conversation and starts a thread. Each request after that includes only two things: the new messages and the ID of the previous response.